**Can a custom compaction trigger and the pause option live in the same edit? Python SDK, Claude Opus 5.6, building a token budget.**

Yes. One `compact_20260112` edit, the beta threshold compaction feature of the Claude Messages API, carries both. Whenever the stop reason is `compaction`, increment your counter and append the content as an assistant message:

```python
response = client.beta.messages.create(
    betas=["compact-2026-01-12"],
    model="claude-opus-5-6",
    max_tokens=16000,
    messages=messages,
    context_management={"edits": [{
        "type": "compact_20260112",
        "trigger": {"type": "input_tokens", "value": TRIGGER_THRESHOLD},
        "pause_after_compaction": True,
    }]},
)

if response.stop_reason == "compaction":
    n_compactions += 1
    messages.append({"role": "assistant", "content": response.content})
```

`TRIGGER_THRESHOLD` must be at least 50,000. Be aware that this check misses one kind of pause: when safeguards block the summary, the stop reason is `refusal`. Looking for the `compaction` block in the content catches every pause.